Pointing an existing static bearer vault credential at a different MCP server is not an in-place edit in the Anthropic Terraform provider. Terraform instead destroys the `anthropic_beta_vault_credential` resource and creates it again. The argument behind this behavior is `mcp_server_url` in the `auth.static_bearer` block, a sensitive String naming the URL of the MCP server against which the credential authenticates.